**Q: I assumed every step-up authentication event in Claude's activity feed names a device, but plenty of mine have no `trusted_device_id`. What am I missing?**

That field is present only for the device key method. In the Claude Compliance API (`GET /v1/compliance/activities`), `step_up_authentication_succeeded` and `step_up_authentication_failed` record the outcome of an additional identity check, and both have an optional, nullable `trusted_device_id` with a value like `"tdev_..."`. On a success it identifies the trusted device that was used. On a failure it identifies the trusted device the attempt referenced.

Check the record's `method` first. Only when it is `"device_key"` should you look for a device id, so a `"webauthn"` check will not name a trusted device. A trusted device is one enrolled on the user's account that can confirm their identity for sensitive actions.